**Q: First time building an eval for our Claude app, and I used `/claude-api build-eval`. I'd like my team to be able to run it again in a few months. Which pieces should actually go into git?**

The recommended set has four parts:

- the runner, which calls your app on each input
- the inputs, meaning the example cases you reviewed
- the grader, which scores each output
- the `.claude/hillclimb/<flow>/` directory, minus its `traces/` directories

The `traces/` directories hold the transcripts of the runs, which are bulk output, so the recommended option leaves them out. The runner and inputs may sit outside `.claude/hillclimb/<flow>/`, so stage them from their own locations. In the workflow's prompt this choice is labelled "Commit the eval (Recommended)", and it quotes the actual file count and size.